Someone who has imagined a personal tracker, an organizer or a system for goals can turn the idea into a working interactive tool by describing it in a chat. The description should cover the purpose of the tool, the experience of using it and the interface the person has in mind. Claude takes that description and produces the app inside the same conversation, with features and styling that match the request.